Before approving a new tool for his team, an engineering lead named Tomasz wants to know which parts of their TDengine IDMP work it covers. His people handle charts, notes on equipment, stored values, and data transfers, so a one-line description isn't enough for him.

The "What's included" list for the IDMP Plugin in the Claude plugin marketplace names these packaged skills:

- `idmp-ai`, for AI availability, chat sessions, and analyses or panels created from prompts
- `idmp-analysis`, for listing, searching, reading, and resuming analyses and preparing their create flows
- `idmp-annotation`, for reading and writing element annotations
- `idmp-attribute`, for attribute definitions, values, history, and expressions
- `idmp-dashboard`, for listing, reading, updating, and templating dashboards
- `idmp-data`, for data import/export

Every name begins with `idmp-` and ends with the area the skill serves, so Tomasz can match each of his team's jobs to a skill by name.